**Q: What does a basic agent run look like in the Python Agent SDK, including getting the cost at the end?**

Iterate over `query()` with `async for`, and pick out the final `ResultMessage` with `isinstance`:

```python
import asyncio
from claude_agent_sdk import query, ClaudeAgentOptions, ResultMessage


async def run_agent():
    session_id = None
    try:
        async for message in query(
            prompt="Find and fix the bug causing test failures in the auth module",
            options=ClaudeAgentOptions(max_turns=30),
        ):
            if isinstance(message, ResultMessage):
                session_id = message.session_id
                if message.total_cost_usd is not None:
                    print(f"Cost: ${message.total_cost_usd:.4f}")
    except Exception as error:
        print(f"Session ended with an error: {error}")


asyncio.run(run_agent())
```

Saving `message.session_id` lets you resume the session later. The `None` check is needed because the Python Claude Agent SDK types `total_cost_usd` as optional. The try block is there because a single-shot `query()` raises after yielding an error result.